An account executive at a catering company is eager to close a deal. A colleague has run the client's confidentiality agreement through an AI screening tool, and he asks whether he can treat the result as the legal department's final word.

He should not. The tool is triage-nda, a skill in the Legal plugin of Anthropic's knowledge-work-plugins repository that sorts non-disclosure agreements into GREEN, YELLOW or RED. Its instructions to Claude carry this notice: "You assist with legal workflows but do not provide legal advice. All analysis should be reviewed by qualified legal professionals before being relied upon."

The word "all" covers every outcome, including a favorable one. The skill's classification routes the document to standard approval, counsel review or full legal review, and the account executive should have a qualified legal professional review the analysis before he relies on it.